# Ticket breakdown: a Ruby catalog service moving from Claude Opus 4.5 to Claude Opus 5.6

The service turns product descriptions into JSON with the Messages API and the Ruby SDK. It uses structured outputs, strict tools, and the MCP (Model Context Protocol) connector. The tickets below cover its request and schema changes.

**Ticket 1: Drop the prefill.** Requests end with an assistant turn that the service has already started. Claude Opus 5.6 rejects prefill, so code from Claude Opus 4.5 or 4.1 removes these turns.

**Ticket 2: Rename the format setting.** Replace `output_format` with `output_config.format`. Ruby spells it `output_config.format_`, Java and PHP use `outputConfig.format`, and C# and Go use `OutputConfig.Format`. This applies to Claude Opus 4.5 and 4.1.

**Ticket 3: Remove rejected settings.** Replace the thinking budget with an effort level and delete the sampling parameters, as required for Claude Opus 4.6, 4.5, and 4.1.

**Ticket 4: Clean the schemas.** Take nonstandard keywords such as `nullable` out of output schemas and strict tools, and add a path for output that fails the schema.

**Ticket 5: MCP.** Pin the MCP tool lists (beta), and rename any MCP server that the API rejects. Tickets 4 and 5 apply to Claude Opus 5.5, 5, 4.8, 4.7, 4.6, 4.5, 4.1, and Claude Sonnet 5.5 and 5.

**Rollout note.** Editing a strict tool changes `tools`. Ship edits to `tools` or `system` (`system_` in Ruby; `Tools` and `System` in C# and Go) in new conversations. A running conversation might need its failing blocks dropped.

**Not needed here.** Only code from Claude Opus 4.1 gets the steps for handling the `model_context_window_exceeded` stop reason and updating an earlier text editor tool version.